**Forum thread: "It answers fine on claude.ai, so why does my API call fail?"**

**Question from tomasz_k:** My recipe-planning chat runs smoothly when I try it by hand on claude.ai with Claude Sonnet 5.6. Through the Claude API with `claude-sonnet-5-6`, I get a 400. My code sets a few sampling parameters, and before each call it fixes typos in older user messages and resends the whole history, thinking blocks included. Do I need the app's system prompt?

**Answer:** You can read that prompt, since Anthropic publishes the one Claude Sonnet 5.6 runs under on claude.ai and in the Claude apps. It is in the release notes: https://platform.claude.com/docs/en/release-notes/system-prompts/claude-sonnet-5-6. Your description, though, already contains two documented causes of a 400, and I would look at those first.

The first is the sampling parameters, the fields that tune how output tokens are chosen. On Claude Sonnet 5.6 they can get a request rejected with a 400. The migration guide covers them under "Request requirements", together with other risky settings such as prefill and forced tool use: https://platform.claude.com/docs/en/models/sonnet-5-6/migration-guide#request-requirements.

The second is your typo cleanup. Adaptive thinking is always on for Claude Sonnet 5.6, and thinking blocks are the parts of a response that hold that thinking. If you alter earlier turns and then return those blocks, the API can respond with a 400. The explanation is on the "Preserved thinking" page: https://platform.claude.com/docs/en/build-with-claude/preserved-thinking.

To tell the two apart, change one thing at a time. Send a request without the sampling parameters, then send one with the history left exactly as it was, and note which change clears the error.